**In an integration test I create a chat, then immediately look for it in the Compliance API Activity Feed. How long should the test wait, and is the wait the same for every event?**

Allow up to a minute. Activities in the Activity Feed (`GET /v1/compliance/activities`) are queryable within 1 minute of occurring, so an instant lookup for `claude_chat_created` may simply be too early.

That one-minute figure has two exceptions. Some `ccr_session_deleted` activities take longer to become queryable, and Security posture activities can also take longer. A test or poller that covers either kind shouldn't conclude that the event is missing just because 60 seconds have passed.